Making the subagent launch return immediately removes the built-in pause from a Claude Fable 5.1 coding agent, but the lead agent still needs some way to hold off, for instance when it has run out of independent work and its next step depends on a subagent's findings. Claude Fable 5.1 often does wait in this design. The harness supports that choice by giving the lead a separate tool that it can call to wait for a result.